A computer science student writing his first Zoom Video SDK program on Linux has two questions about sending messages to participants: when should he grab the object that does the sending, and how does he know a send worked?

The `CommandHandler` example in the Zoom plugin, part of Anthropic's knowledge-work-plugins repository, answers both. Its constructor leaves the `IZoomVideoSDKCmdChannel*` pointer as `nullptr`. The pointer is fetched lazily from `IZoomVideoSDK::getCmdChannel()` on the first send and checked for null before use. A send counts as successful only when `sendCommand()` returns `ZoomVideoSDKErrors_Success`; any other result logs the error code and returns `false`.

```cpp
if (!m_cmdChannel) {
    m_cmdChannel = m_sdk->getCmdChannel();
}

if (!m_cmdChannel) {
    printf("[CMD] Command channel not available\n");
    return false;
}

ZoomVideoSDKErrors err = m_cmdChannel->sendCommand(nullptr, command.c_str());
if (err == ZoomVideoSDKErrors_Success) {
    printf("[CMD] Sent to all: %s\n", command.c_str());
    return true;
}
```